A video editing company's support agent runs on Managed Agents. Its custom tool finds the right manual pages but returns them as one blob with URLs typed inline. The developer wants each page kept separate, with its own address and heading.

Claude Platform's `search_result` content block provides that structure. Managed Agents accepts it only in tool results, and a `user.custom_tool_result` event is one example of a tool result that can carry it. Every block must include `citations`, with `enabled` set to `true`:

```json
{
  "type": "search_result",
  "source": "https://docs.example.com/export-presets",
  "title": "Export Presets",
  "content": [{ "type": "text", "text": "Open the Export panel and choose a preset." }],
  "citations": { "enabled": true }
}
```

Only text is supported inside the block, so manual screenshots stay out. The setting also doesn't produce citations in the output, since `agent.message` events don't include them.